Hannah is writing a controller program that drives Claude Code as a subprocess. It already reads streamed JSON coming out, and she would like the input side to be streamed JSON as well instead of plain text.

Claude Code's `--input-format` flag sets the format of the input in print mode, the `-p` form of the CLI. It offers two values, `text` and `stream-json`. For JSON streams in both directions, she runs:

```bash
claude -p --input-format stream-json --output-format stream-json --verbose
```

Input and output are configured separately. `--output-format` has three options (`text`, `json` and `stream-json`), whereas `--input-format` has only the two, so plain `json` is not among the input choices. Hannah's controller supplies either text or a JSON stream.